A bookkeeper reviewing a skill for Anthropic's small-business plugin notices that it writes an HTML file while building a cash page. It seems helpful to offer that file for download as well, and she asks whether the skill should.

The plugin's artifact style guide says no, under the rule "One page, one deliverable — never hand over the HTML twice." The HTML file written during the build is scaffolding. The skill publishes the artifact and stops, without attaching the .html, surfacing it as a download or offering it alongside the page. The reason is practical: an owner handed both has to work out which one is real, and the answer is always the artifact.

Only a genuinely different format that the skill already promises ships next to an artifact, such as an XLSX workbook, a DOCX redline or a PDF packet.